# Always present, null or unset: comparing `anthropic_beta_agent` attributes

The `anthropic_beta_agent` data source, part of the public beta Anthropic Terraform provider, reads a Claude Managed Agents agent. Its attributes treat "nothing was specified" in different ways, which matters when a configuration tests them.

| Attribute | Meaning | Behavior in the default or empty case |
|---|---|---|
| `execution_identity` | The execution principal for runs of the agent | Always present; `{"type": "service_account"}` when runs carry no customer-named principal |
| `model.effort` | How hard Claude works on each inference call | Always present; resolved to the per-model default at save time when not supplied |
| `model.inference_geo` | Geographic region for model inference | May be unset; requests then fall through to the workspace's `default_inference_geo` |
| `archived_at` | When the agent was archived | Null if the agent is not archived |
| `multiagent` | Multiagent orchestration configuration | Null when the agent is single-threaded |

Two attributes never go missing. An agent whose runs have no customer-named principal still reports an identity, the service account form. An agent saved without an effort level still reports one of `low`, `medium`, `high`, `xhigh` or `max`, each of which is a nested attribute of `model.effort`.

For two others, null carries information. A null `archived_at` means the agent has not been archived; it sits beside `created_at` and `updated_at`, which are RFC 3339 timestamps. A null `multiagent` means a single-threaded agent. That attribute defines two nested attributes, `coordinator` and `multiagent_20261001`.

`model.inference_geo`, a String, fits neither group neatly, because an unset value hands the choice of region to the workspace default.